# Timeline of INC-2033, a Fictional Incident Thread in Anthropic's On-Call Kit

Anthropic's `anthropics/oncall-kit` repository on GitHub contains invented incident threads that serve as test fixtures. One of them is `test-fixtures/corpus/threads/INC-2033.md`. Its heading reads "INC-2033 — 2026-07-01 (FICTIONAL — test fixture)", so none of the events below actually happened. The file is written as a chat log with two participants, an automated account called alerts-bot and a responder named Dan Kovac.

**15:45 on 2026-07-01, the alert.** alerts-bot posts that `mq-depth` is firing and points readers to #ci-alerts. Dan Kovac replies "on it."

**First guess.** Dan Kovac asks whether upstream CI is slow and rules that out in the same message because pipeline durations are normal. His attention moves to the coordinator.

**Investigation.** He looks at the `mq.depth` panel and searches the coordinator logs with this command:

```
grep 'lease\|lock' coordinator.log
```

He also uses the releases feed to check whether a deploy touched the coordinator in the window.

**Root cause.** The thread records it as "depth growth: retry storm."

**Fix.** Dan Kovac pauses retries.

**+31m, resolution.** His last message says "metrics back to baseline. resolving."

The thread belongs to the On-Call Kit, which puts Claude in a team's incident channel and offers playbooks, templates and a guided setup that drafts those playbooks from the team's own incident history. Anthropic labels the kit a reference implementation that is not maintained and not accepting contributions. The fixture file carries a 2026 Anthropic PBC copyright header and the SPDX license identifier Apache-2.0.